Claude Platform on AWS differs from Claude on Amazon Bedrock in who runs it: Anthropic is the operator. Billing goes through AWS Marketplace, and access to features is typically same-day, which describes the usual case and is not a guarantee. Developers who already call Claude through Bedrock have a migration guide available to follow.